The operations lead at a game studio, Dmitri, wants two protections: total Claude spending must stay under a figure the board approved, and one enthusiastic contractor shouldn't take most of it. He expected to have to choose between them.

Spend limits on Claude Enterprise cover both, because they exist at two levels in Organization settings > Usage. An organization-level limit is the maximum spend for all usage across the organization. An individual-level limit is the maximum spend for one specific user. Dmitri sets the board's figure as the organization limit and gives the contractor an individual limit. The two work hierarchically: a user cannot exceed their individual limit or the organization limit, whichever is lower. Giving the contractor a generous personal number therefore never lets them spend past the organization's maximum.